A developer who wants to see how several language model calls can be combined in sequence, side by side, or along a path chosen from the input can find all three arrangements in one place. These patterns are called prompt chaining, parallelization and routing, and short Python versions of each exist to teach the core ideas. They are samples and should not be treated as production code. Anthropic published them on December 19, 2024, in the Claude Cookbook under Agent Patterns, in the notebook titled "Basic workflows".